`claude --resume` lets you choose a past Claude Code session from a list. Its counterpart inside a session that is already running is the `/resume` command. Both are for selecting which conversation to return to, whereas `claude --continue` simply reopens the most recent session in the current directory.

```bash
claude --resume
```